`report:read:list_chat_sessions:admin` and `report:read:chat_session:admin` are the granular OAuth scopes for Zoom Team Chat's two report endpoints. In the Zoom plugin's granular scopes reference, part of Anthropic's knowledge-work-plugins repository, the first belongs to "Get chat sessions reports" and the second to "Get chat message reports". Both begin with `report:` instead of `team_chat:`, and each endpoint appears with its `:admin` scope only.